**Q: If Claude pulls a whole file from Microsoft 365, what is it actually working on?**

It works on a copy. After Claude asks the Microsoft 365 connector for a full file rather than just the text extracted from it, a copy of that file is saved in the session, and Claude works from that saved copy. Requesting the complete file this way is possible only in Claude apps that can save files. Anthropic described this behavior in its Claude changelog entry "Request full Microsoft 365 files," which says: "Claude works from a copy of the file saved in the session."